# Worked example: recovering the Sentry triage deployment after its vault is archived

Suppose a team runs the Sentry triage quickstart from `anthropics/claude-quickstarts`, and someone deletes or archives the vault (the store for the Sentry OAuth credential) while the Claude Managed Agents deployment still references it.

**Finding the cause.** Each trigger writes a deployment run record, which includes `error.type` if no session was produced. The history is available with:

```bash
uv run python runs.py
```

It shows `vault_not_found_error` or `vault_archived_error`, and the failure has paused the deployment. Permanent failures such as `vault_not_found_error`, `agent_archived_error` and `environment_archived_error` trigger this auto-pause and set `paused_reason`, which stops a misconfigured deployment from failing on schedule indefinitely. A rate limit or backend error is transient and would not have paused anything.

**Why a plain `ant apply` does not fix it.** The CLI notices the problem too and refuses to guess. It prints `refusing to apply` when a resource in `claude-lock.json` was changed, archived or deleted in the Console. `--force` makes it overwrite the edit or create a replacement.

**The repair.**

```bash
ant apply --force --yes vaults
./agents/setup.sh
ant beta:deployments unpause --deployment-id $CLAUDE_DEPLOYMENT_ID
```

The first command creates a replacement vault. The second adds the credential to it and points the deployment's `vault_ids` at the new vault. The third lifts the pause.

**What to expect next.** `unpause` resumes from the next occurrence, and the mornings that were missed are not backfilled. A pause blocks only future scheduled triggers: in-flight sessions continue and manual runs still work, so the team can test the repair by hand before unpausing. Using `archive` on the deployment would have been terminal.